Twice the speed of Claude 2.1, Anthropic's previous model, is the figure that Anthropic's Sourcegraph case study gave for chat and command responses from the default model on the free version of Cody. Cody is the AI coding assistant made by Sourcegraph. The model in that default role, which the case study also described as having improved coding abilities, was Claude 3 Sonnet.